An architect faces thousands of files in a retail back-office system and wants a picture of its main parts and how they lean on each other. The deep-analysis step of `modernize-assess`, in the code-modernization plugin for Claude Code, supplies it. That step runs three subagents in parallel, two `legacy-analyst` agents and one `security-auditor`, and Claude waits for all three before synthesizing their results.

One `legacy-analyst` builds the structural map. It identifies the 5–12 major functional domains, the files that belong to each, and how the domains depend on each other through control flow and shared data. It returns a markdown table and a Mermaid `graph TD` diagram, clustered with `subgraph` and held to at most about 40 edges. It cites repo-relative paths and flags dangling references.